Monitoring and admin controls for Claude Cowork enterprise deployments cover three areas. Usage analytics are available in two places, the admin dashboard and the Analytics API. OpenTelemetry support, which is also used for monitoring, has been expanded. Connector permissions are granular. Anthropic lists all three among the topics of its webinar on deploying Cowork with PayPal.